Customers of Delight.ai, at the time Clara Park spoke with Anthropic, depended on the company to diagnose and deploy fixes to their AI support agents. Park, a software engineer on Sendbird's AI/ML team, said "We want them to own that themselves." The plan she outlined called for an agent that keeps learning, visibility for customers into what is failing and the reasons for it, and repairs that involve no human in the loop. The team's name for this planned direction is Zero-Touch Improvement.